# Decision guide: choosing an agent-loop latency lever on the Claude API

A Claude agent's loop alternates between sampling the model and running tools. The shape of the task determines which change makes it faster.

**Does every task open with the same lookup?** Prefetch it. Your code runs that tool call outside the loop and places the result in the first user turn, which spares the model one round trip. Fetching the order named in a refund request is a typical case.

**Does the agent page through long tool results?** Return bigger pages. With double the rows per lookup, for example, the agent reaches the end in fewer lookups.

**Does the task split into independent lookups or checks?** Send them to subagents in parallel, each with only the context it needs. On the Messages API a subagent is a separate request with its own `messages` array. Haiku 5.5 fits simple lookups because it is fast. Pieces that demand more judgment may need a larger model, and parallel execution should still shorten the wait.

**Does the job make many tool calls or return large results?** Consider programmatic tool calling, in which the model writes one script that makes the calls from a code execution container and then reads only the printed output. Two costs come with it: a fixed overhead to start the container and write the script, and the trip out to your code and back that each call still makes.

**When is programmatic tool calling the wrong choice?** Stay with direct calls in two cases:

- The model has to read each result before it can pick the next call.
- The job involves only a few calls with small results.